In an amateur football league's stats tool, the organizer tells the lead agent which folder holds the weekend's match reports. The lead then asks a helper to "extract the scores from the reports," and the helper has no idea which reports are meant or where to save its results.

This follows from how multiagent sessions work in Claude Managed Agents (beta). Every agent runs in its own thread with a separate conversation history. Threads share the container's filesystem, but none of them sees another's conversation, so the folder the organizer named never reached the helper. Every delegated task must include its input and output file paths.

The fix belongs in the lead's `system` prompt, set in `client.beta.agents.create` in the Python SDK:

```python
system="Delegate each match report to the extractor. In every task, state the path of the input file and the path of the JSON file to write. Write the final table to /mnt/session/outputs/."
```

Once a helper writes its file, the lead can read it from the shared filesystem.